**`client.beta.messages.create` with strict prefix binding (Python SDK)**

`client.beta.messages.create` is the Python SDK method for sending Claude API requests with beta headers through its `betas` argument. Called with `thinking-binding-controls-2026-08-01` and `prefix_mismatch_behavior` set to `"error"`, it gives strict prefix binding on any account: a Claude Sonnet 5.5 thinking block replayed after the system prompt, `tools` array or earlier messages changed gets the request rejected. Supply your own `tools` and `messages`.

```python
response = client.beta.messages.create(
    model="claude-sonnet-5-5",
    max_tokens=16000,
    thinking={
        "type": "adaptive",
        "display": "summarized",
        "block_binding": {"prefix_mismatch_behavior": "error"},
    },
    output_config={"effort": "xhigh"},
    tools=tools,
    betas=["thinking-binding-controls-2026-08-01"],
    messages=messages,
)
```